Inspecting a freshly generated certificate, a developer at a restaurant menu-management platform expected to see RSA and finds an elliptic-curve key instead. The certificate belongs to the authority created while setting up the Claude connection, and the developer wonders whether setup went wrong. The result matches the release. In release 3.0.0 of the MCP tunnel stack for Claude Enterprise, dated December 15, 2026, a certificate authority (CA) that the setup component created used ECDSA P-384. A CA is what signs certificates, and ECDSA P-384 names the signature algorithm and its curve. The setup component ran from the proxy image, `tunnel-gateway` at `v1.0.0`. The statement covers a CA created by the setup component, so the developer can note ECDSA P-384 in the runbook as the expected value for that CA.